**`ENABLE_PROMPT_CACHING_1H` and `FORCE_PROMPT_CACHING_5M` in Claude Code**

`ENABLE_PROMPT_CACHING_1H` is an environment variable that Claude Code added in version 2.1.108 (April 14, 2026). It opted the user into a 1-hour prompt cache TTL (time to live, or how long a cached prompt lasts) on API key, Bedrock, Vertex, and Foundry. The same release added `FORCE_PROMPT_CACHING_5M`, which forced a 5-minute TTL. The older variable `ENABLE_PROMPT_CACHING_1H_BEDROCK` was deprecated, although Claude Code still honored it.